**I'm the Owner redeeming the pairing code. I assume Claude Tag inherits my permissions and connected tools?**

That assumption is wrong: pairing gives Claude Tag no one's existing access. It takes nothing from you as the Owner, nothing from the Slack admin who installs the app, and nothing from any workspace member's connected tools. Pairing creates a new Slack participant tied to your Claude organization. That participant can't reach your external systems until an Owner adds connections, which are Claude Tag's own sign-ins to tools; on Enterprise, a Claude Tag admin or a channel manager can add them too. A member's personal connectors stay separate and can serve only that member's own requests once the member allows it.